On the `/artifacts` endpoint of Claude's organization analytics API, the `product` field takes four values: `chat`, `claude_code`, `cowork` and `chat_cowork_unified`. The last one stands for Chat and Cowork unified, which is Cowork's features inside claude.ai chat. These four occur because they are the surfaces that create artifacts. Of the five canonical Cost & Usage product names, `office_agent` is the one that does not occur on this endpoint.